Live chat in a bike-share support app kept working after the team restricted its Claude organization to known networks, so the rollout looked finished. A separate machine, however, summarizes rider complaints once a night and hasn't run since the change.

After IP allowlisting (in beta) is turned on, the next step is to watch applications for 403 `permission_error` responses. The Messages API sends one, with the message `Your IP address isn't in this organization's allowed range.`, when a request comes from an unlisted address. Jobs that run only daily or weekly belong in this check, since a missing address shows up only when the job fires. Any address that was missed gets added to the list.

A Claude Enterprise organization has one more check: ask users on each network to confirm that they can still open Claude.